A bioinformatics developer leaves Claude Code running unattended while it executes a long alignment job in the background. The job needs about an hour but is stopped at thirty minutes. She doesn't want ordinary commands to get longer timeouts as a side effect.

`BASH_DEFAULT_BACKGROUND_TIMEOUT_MS` fits. Background commands in unattended sessions have a 30-minute default time limit, and a value above `1800000` milliseconds raises it while foreground timeouts stay the same. For 90 minutes:

```json
{
  "env": {
    "BASH_DEFAULT_BACKGROUND_TIMEOUT_MS": "5400000"
  }
}
```

Three conditions apply. The value is capped at the background maximum, which is 2 hours by default. It is ignored in a `-p` (non-interactive) run whose prompt is passed as text. It also requires Claude Code v2.1.336 or later.